**Get Review Item with curl**

Get Review Item is the beta Compliance API endpoint of the Claude API at `GET /v1/compliance/review/items/{item_id}`. It returns one message that Anthropic flagged for your organization to review, including its request and response. From a shell, the call looks like this:

```bash
curl https://api.anthropic.com/v1/compliance/review/items/$ITEM_ID \
    -H 'anthropic-version: 2026-10-21' \
    -H "Authorization: Bearer $ANTHROPIC_API_KEY"
```

`$ITEM_ID` holds the message ID as the client received it or as a review case lists it, such as `msg_...`. A message recorded with a user profile also needs that profile's ID in the `anthropic-user-profile-id` header.